Back from two weeks of leave, a data engineer has a queue of assigned tickets and a free afternoon. She would like to start on the most urgent one and finish with something she can check before closing it.

Her team has already connected its issue tracker to Claude Code via MCP, a one-time `.mcp.json` configuration that this workflow requires. Two short prompts carry the work:

```
> what's the top-priority issue assigned to me?
> go ahead and fix it
```

Claude Code queries the issue tracker, reads the ticket, locates the relevant code, proposes a fix and runs the tests. When the session ends she has a reviewable diff, meaning the set of code changes laid out for inspection, together with the context needed to close the ticket. All of it happens in one conversation.